**Trading an API key for a token doesn't help**

A developer on a recipe app finds that sandbox code can't create a memory through the Claude API: it gets 403. He replaces the API key with a different kind of credential, hoping the restriction concerns keys alone.

It does not. In Claude Managed Agents (beta, header `managed-agents-2026-04-01`), Claude API access tokens used from a `limited` cloud sandbox fail in the same cases as API keys, so the memory call is still rejected. Other Claude credentials that come from an organization other than the session's also fail, on every call listed as restricted.

Memory writes through the API already fail, while many other listed errors arrive in stages from December 14, 2026. His remedy is to move the listed call out of the `limited` sandbox, since changing the credential type leaves the failure in place.